The `BrowserZoomInput` object in the Claude Messages API, the input of the browser `zoom` action, has two fields. `region` is required and holds an array of numbers in the order `[x0, y0, x1, y1]`, given in viewport pixels; its minimum and maximum lengths are both 4. `tab_id` is an optional string, or null, that names the tab to act on. When `tab_id` is omitted, the active tab is used.

```json
{ "region": [20, 60, 420, 260], "tab_id": null }
```